Turn ordering in the Claude Messages API, meaning the sequence of `user` and `assistant` messages in a request, became less strict on October 8, 2024. Two restrictions were loosened. Consecutive messages with the same role, whether `user` or `assistant`, were combined into a single message where they had previously caused an error. In addition, the first input message was no longer required to be a `user` message.